**Letting a Desktop scheduled task update itself**

A scheduled task in Claude Code Desktop can rewrite its prompt or move its own schedule, but only with a person taking part. On every occasion you have to start the task with **Run now** and then approve the call, so a single earlier approval does not cover later updates. The call that you approve goes to an MCP (Model Context Protocol) tool named `update_scheduled_task`.